To retest what can be handed to Claude, a user can start with visual work like illustrating a concept, building a website, or prototyping an interface. A research question without a set answer can be turned into a memo, report, or deck. Long plans, reports, and decks can be checked for mistakes and inconsistencies, for instance a chart that disagrees with its source data. A request can also name the finished spreadsheet or document instead of an outline, and more often than not one pass suffices. Anthropic recommended these four starting tasks for Claude Opus 5.5 on November 12, 2026.